**Q: I manage a Console organization. Can I list our spend limits from C#, and will the cap from our usage tier show up in that list?**

Yes on both counts, given a recent enough Anthropic C# SDK. The feature grew over three releases. Version 12.53.0 (2026-09-30) added the list spend limits endpoint. Version 12.57.0 (2026-10-14) began returning a Console organization's usage-tier spend cap as a spend limit. That entry is read-only, so you can see the cap but not edit it as a spend limit.

Version 13.0.0 (2026-10-21) then added a `workspace_id` filter and the `usage_tier` scope type to list spend limits. Be aware that 13.0.0 also carried a breaking change, support for the new API version 2026-10-21.